**`signing_secret`**

`signing_secret` is a string field on an organization webhook endpoint, a beta feature of the Claude API. The value starts with `whsec_` and is created with the endpoint. It is what you use to verify the signature on each delivery before trusting an event. Only the responses that create the endpoint or replace the secret include it, so store it securely.